**Approval alone doesn't unlock the list download**

Being approved to offer Enterprise Frontier Safeguards (EFS) covers only half of what the eligibility list download requires; accepting the EFS terms is the other half. Confirm both, and confirm that you aren't calling with a credential from your internal organization, whenever the Claude API answers a newest-version request with 404 or with nothing in `data`. A lasting error or an empty list goes to your Anthropic account team. These checks are for platforms whose customers don't apply to Anthropic directly.